**Q: Which kinds of Claude Code sessions can run in a self-hosted environment? Code Review too?**

Code Review can't yet. Code Review and Claude Security sessions don't route to self-hosted environments, and support for those two surfaces follows separately.

A self-hosted environment executes cloud sessions on infrastructure your organization operates, and sessions started from these surfaces can run there:

- claude.ai/code
- the mobile and desktop apps
- cloud scheduled tasks
- the terminal, with `claude --cloud` or an `--environment` dispatch

Claude Tag sessions can run there too, though Claude can use Claude Tag bundles in them only through a self-hosted Agent Proxy. The feature is in public beta on Team and Enterprise plans and is off by default.